From each episode transcript, a podcast platform produces show notes, chapter titles, quotes, a newsletter blurb and six social posts. All ten Claude API calls begin with the same transcript. The developer noticed that reuse only worked when the first call ran alone, so the pipeline now waits for the complete show notes before starting anything else, which is slow.

That wait is longer than prompt caching requires. A cache entry, the stored prefix up to a `cache_control` breakpoint, becomes readable as soon as the first response begins streaming. For a fan-out of N requests sharing a prefix:

1. Send one request.
2. Await its first streamed token, not the full response.
3. Fire the remaining N-1 requests.

Those later requests read the entry that the first one just wrote. Firing all N together makes every one pay full price.